An organization that already ran Okta, Microsoft Entra ID, or SPIFFE could, from May 4, 2026, use that identity provider to authenticate its workloads to the Claude API. The same held for AWS IAM, Google Cloud, GitHub Actions, Kubernetes, and others. The provider issued a short-lived OpenID Connect (OIDC) token, which served instead of a static API key with a long lifetime. Anthropic launched this method under the name Workload Identity Federation.